**Q: We trialed Claude Sonnet 5.6 for a week and want to put those threads back on Sonnet 5.5. They're both Sonnet, so the thinking should be interchangeable, right?**

It isn't interchangeable. In the Claude Sonnet line, thinking blocks (the reasoning returned in assistant turns) carry forward but not back. Claude Sonnet 5.6 reads blocks from Sonnet 5.5 and Sonnet 5, and Sonnet 5.5 reads blocks from Sonnet 5. Going the other way, Sonnet 5.5 can't read what Sonnet 5.6 produced, and Sonnet 5 can't read blocks from either of the newer two.

Your threads can continue on Sonnet 5.5, but the API drops the Sonnet 5.6 blocks for those requests without billing them or raising an error. Leave the blocks in your stored history so Sonnet 5.6 can use them if you return.